**Worked example: a founder's afternoon with Claude's web search and research**

Dana is preparing a business proposal and uses Claude at three points, picking a different setup each time.

Her first question is narrow. She has a call with a prospective partner and wants basic information about that company. Looking up a specific company is a standard job for Claude's web search, alongside checking the weather, pulling recent headlines, or learning who won last night's Lakers game. A lookup like this is straightforward and factual, and it takes one or two tool calls (individual actions such as searches), so web search is the right size for it.

Later Dana wants to see how her main competitors stack up against one another. One search will not cover that. Claude's research feature is built for comprehensive gathering that runs to five or more tool calls over 1-3 minutes, and comparing business competitors is among the tasks it handles. She could equally use research to refresh an outdated internal document with information from the web, or to sort out priorities and action items from her calendar and email.

The last piece is the proposal's discussion of emerging technologies. Dana uses extended thinking together with research for this, because the pairing lets Claude first plan its approach thoughtfully and then gather information comprehensively. The same pairing would serve someone analyzing multiple scientific papers for a research project. Research pulls the sources together with proper citations, and the final report that it delivers is a longer one.